An IT administrator at a game studio plans to switch how the organization's Claude Code settings are applied and to rearrange which team's settings take priority. He wants both changes to land together rather than leave the studio half-changed.

The beta Claude Code Managed Settings API puts both values behind a single configuration path. He first reads the current managed settings mode and the RBAC Group order, meaning the ordering of the member groups that have settings:

```
GET /v1/organizations/claude_code/managed_settings/configuration
```

Then he writes to the same path:

```
POST /v1/organizations/claude_code/managed_settings/configuration
```

That POST can change the mode, the RBAC Group order, or both. Because it is one atomic write, a request that changes both applies them together, so he does not need two separate calls for the mode and the order.